A build engineer named Kofi runs Claude Code inside a CI pipeline. The workspace needs some preparation, such as installing dependencies, and he wants it done as a deliberate one-time step, not whenever a developer opens an ordinary session.

The `Setup` hook event in Claude Code is meant for exactly this: one-time preparation in CI or scripts. A hook is a user-defined handler, for example a shell command, that Claude Code runs automatically when an event fires. `Setup` fires under specific launch conditions. It fires when Claude Code is started with `--init-only`. It also fires when Claude Code is started with `--init` or `--maintenance`, provided that the run is in `-p` mode.

Kofi attaches his preparation script to `Setup`. His pipeline can then include a step with `--init-only`, or add `--init` or `--maintenance` to a run that already uses `-p`.